**400 on retry: token "must be redeemed by continuing the partial response"**

The refusal hit while server tools were running. I resent the identical beta Messages API body with the `fallback_credit_token` and got that 400. I thought an identical body always worked?

**Answer:** It doesn't always. The token, which refunds the cache-miss cost of retrying a refusal on the fallback model, may be redeemable only by continuation if it was minted in the middle of a server-tool loop and the partial content was continuable. Retry with the same body plus one appended `assistant` message containing the refusal's partial text (trailing whitespace stripped from the final text block) and paired server-tool blocks, with the token attached. One exception applies: if your request used `output_format` or a forced `tool_choice`, neither form may work, so discard the token and retry without it.